**Q:** We're migrating Claude Desktop from Amazon Bedrock to Claude Enterprise. I assumed everyone's scheduled tasks stay on their laptops like before. Right?

**A:** Not necessarily. If a user can run tasks in the cloud, for example because **Chat and Cowork unified** is on for them, Claude Desktop can move their scheduled tasks to run in your Claude Enterprise organization in the cloud. The move covers scheduled tasks in the Claude tab that are on, and it includes tasks migrated from Claude (third-party), meaning the app you ran on your cloud provider. There is one exception: if your organization has the HIPAA configuration applied, Claude Desktop doesn't move any tasks.